**One unloadable comment affects every member**

An organization's attestation comments are loaded together on the claude.ai Security posture page. A single stored comment that cannot be loaded therefore puts a message in front of all members, may survive a reload, and is not identified by the page. A different failure can touch only one user's loading of the comments, in which case reloading can resolve it and a colleague might see nothing wrong. Both situations produce the same "comment that couldn't be loaded" message.